A school treasurer has a budget spreadsheet sitting in her inbox as an email attachment and would like Claude to go through it with her. She has a Pro plan but has never linked her email to Claude, so she wonders where to begin.

Getting Claude to work with Gmail attachments takes a few steps. First she opens the Connectors page in Claude and connects Gmail, which lets Claude reach her emails through the Gmail connector. Because she plans to work in chat, she also checks that code execution and file creation are turned on, since chat needs both for this feature. Then she asks about the attachment, for example the spreadsheet in the email from the principal, and Claude can download the file and read or work with it.